Anthropic Interviewer, the research survey tool on Claude Free, Pro and Max, has a one-way relationship with Claude's Memory feature for sessions completed in December 2025. If the participant has enabled Memory, Claude may access information from that person's previous conversations during the interview. The interview responses do not flow back the other way: they are not added to the participant's Memory, and they are not used to personalize future conversations with Claude.